A city parks department has an agent summarize thousands of tree-inspection notes. Its worker treats any failed turn as the end of the job and deletes the job record, yet staff later find that the summary was produced anyway.

Claude Managed Agents (beta) reports such a failure as `session.status_idle` with stop reason `retries_exhausted`. It means the agent's turn failed on an error: either retries ran out or the error can't be retried, as with a billing failure. It isn't necessarily the last word.

The summary is a workflow run, a background program that coordinates many agents, and it might still be running when this idle arrives. If a run has ended and the agent hasn't read its result, the server starts a new turn with no input from you, and the session returns to `running`. Keep the record and wait for the next idle.